**Where `compaction_control` works best**

`compaction_control` enables automatic context compaction for `tool_runner` in the Anthropic Python SDK (0.74.1 or later), replacing an agent's history with a summary when tokens exceed a threshold. Per the Claude Cookbook (November 2025), it works best with client-side tools, standard agentic workflows with regular tool use, file operations, database queries and API calls. Server-side extended thinking and server-side web search tools are not a good fit. On Opus 4.6, server-side compaction is recommended over this SDK-level configuration.